**Q: When listing org rate limits with the Anthropic Python SDK, do I need to write my own pagination loop?**

You don't. Iterating over the result of `client.organization.rate_limits.list()` fetches more pages automatically as they're needed:

```python
client = anthropic.Anthropic()

rate_limits = client.organization.rate_limits.list()

for entry in rate_limits:
    print(entry.group.type)
    if entry.models:
        print("  " + ", ".join(entry.models))
    for limit in entry.limits:
        print(f"  {limit.type}: {limit.value}")
```

Every entry that the Rate Limits API returns gives you `entry.group.type`, `entry.models` and `entry.limits`, and each item in `entry.limits` has `limit.type` and `limit.value`. Check `entry.models` before joining it, since it may be empty. The default client takes your Admin API key from `ANTHROPIC_API_KEY`.